**Exercise with answer key: find three faults in a Claude request**

A Messages API request to `claude-opus-5-6` enables the web search tool (Claude's access to current web content) and uses `search_result` blocks, which carry an application's own citable content. Two of its messages are shown. Identify what is invalid.

```json
[
  {
    "role": "assistant",
    "content": [
      {
        "type": "search_result",
        "source": "https://docs.company.com/overview",
        "title": "Product Overview",
        "content": [{ "type": "text", "text": "Acme Dashboard monitors distributed systems." }]
      }
    ]
  },
  {
    "role": "user",
    "content": [
      {
        "type": "tool_result",
        "tool_use_id": "toolu_01A09q90qw90lq917835lq9",
        "content": [
          { "type": "text", "text": "Prices are listed per user." },
          {
            "type": "search_result",
            "source": "https://docs.company.com/pricing",
            "title": "Pricing Plans",
            "content": [{ "type": "text", "text": "Starter is $10 per user per month." }]
          }
        ]
      }
    ]
  }
]
```

**Answers**

1. *Wrong role.* The overview result sits in an assistant message, which is rejected. Search results may appear only in user messages, at the top level or within a tool result, so this one moves to a user turn.
2. *Stray text block.* "Prices are listed per user." shares a `tool_result` array with a `search_result`, which returns a validation error. Moving the sentence into the `content` array of the Pricing Plans result fixes the request and makes the sentence citable too.
3. *Citations left off.* Neither result sets `citations`, so both use the disabled default. Uniformly disabled citations would be acceptable without web search, but with that tool enabled in the request, every `search_result` block needs `"citations": {"enabled": true}`. Adding it to just one of the two would still fail.